`agents.update()` is the Claude Managed Agents (beta) SDK call for changing an agent that already exists. When the update changes the agent, the platform stores the result as a new version under the same agent ID. Sessions created afterward use that new version unless they pin a specific one. Any session created before the update stays on the version it started with.